# Decision Guide: Does a Zoom Team Chat Bot Need a Database?

The Zoom plugin is a partner-built Claude plugin for planning, building and debugging Zoom integrations, kept in the GitHub repository `anthropics/knowledge-work-plugins`. Its team-chat skill includes an example titled "Database Integration (Stateful Bots)". A stateful bot is one that keeps stored information between interactions, and the example names the situations in which a bot should do so.

## Three questions to ask

1. **Does the bot run multi-step workflows?** If so, the example advises storing state.
2. **Does the bot handle approvals?** Approvals are the second reason the example gives for keeping state.
3. **Does the bot link Zoom users to internal system users?** That link is the third thing that calls for storage.

A yes to any of the three puts the bot among the cases the example covers.

## What to create after a yes

Three tables are offered as suggestions:

| Table | Columns |
|---|---|
| `installations` | `account_id`, `bot_jid`, `created_at` |
| `users` | `zoom_jid`, `internal_user_id` |
| `workflows` | `workflow_id`, `status`, `payload_json` |

Two of the tables correspond by name and columns to the questions above. The `users` table puts `zoom_jid` beside `internal_user_id`, which matches the need to link a Zoom user with an internal system user. The `workflows` table, with its `status` column, matches the need for multi-step workflows. Approvals have no table of their own among the three suggestions. The remaining table, `installations`, pairs an `account_id` with a `bot_jid` and adds `created_at`.